**Q: Have AWS creds. Where's the Bedrock option in the Claude Code login?**

It sits under the third-party choice. Start Claude Code:

```bash
claude
```

At the login prompt, select **3rd-party platform**, then **Amazon Bedrock**. That launches the login wizard, which handles the Claude Code side of the configuration.

The wizard doesn't cover the AWS-side prerequisites, which you complete once per account. Before running it, open the Model catalog in the Amazon Bedrock console, select an Anthropic model, and submit the use case form. If `claude` shows the chat prompt because you're already signed in, type `/setup-bedrock` in full to open the same wizard.